The founder of a three-person device startup looks at a complete-seeming AI-drafted study plan and asks whether she can now cancel the statistician and the lawyer to save money. The README of the Clinical Trial Protocol skill in anthropics/healthcare, the Claude Code skill that produced her draft, says no. Under the heading "NOT MEDICAL/LEGAL/REGULATORY ADVICE", it states that generated protocols do not substitute for professional biostatistician review, FDA Pre-Submission meetings or legal review. It gives the reason: "Clinical trial protocols are complex, high-stakes documents requiring expertise across multiple disciplines." It therefore calls consultation with clinical trial experts, biostatisticians and regulatory affairs specialists essential. She keeps both engagements and treats the skill's output as a preliminary protocol for those professionals to examine.